**Decision guide: which errors should end an async tool loop?**

An async tool loop on the Claude Messages API keeps slow tool work running in your application while Claude continues, then sends each outcome as a later `tool_result`. Two kinds of error can interrupt it, and they call for different treatment. The details here refer to Anthropic's reference loop in Python.

**A tool fails.** When a quick tool raises an error, or a slow tool can't be started, the loop should carry on. Answer the call with a `failed` result. The reference loop does this. The programs in the tutorial "Build an async tool loop" don't do it for your own tools, so you add the step yourself.

**An API request fails.** The first defense is the client's retry setting:

```python
client = anthropic.Anthropic(max_retries=10)
```

The SDK's default is 2. Ten retries typically finish in less than a minute, though they take longer when the API specifies how long to wait. If the final retry also fails, or the error is one that the SDK doesn't retry, the loop ends and its `finally` block stops whatever work is running.

From there, ask whether the running work has to outlast those retries.

- If it doesn't, keep the reference behavior.
- If it does, catch overload errors and connection errors, and send the request again while calls are running. Put a delay between attempts and a limit on them.

The second path goes against the usual advice, which is to avoid wrapping the SDK in your own retry loop. It is an accepted exception here because it keeps the running work alive. A long test run that would otherwise be stopped by the `finally` block can still finish and report its outcome.